A high school teacher, Mr. Alvarez, uploaded a grading workflow to Claude last year. The rubric has since been replaced, and he wants the old one gone from his account rather than merely switched off.

What he uploaded is a custom skill, a package that teaches Claude a specific workflow. Removing it takes five steps:

1. Navigate to Customize > Skills.
2. Click the skill in the list to see its details.
3. Disable it with the toggle in the upper right corner.
4. Click the "..." button next to the toggle and select "Delete."
5. Click "Delete" in the confirmation prompt.

If the school returns to the old rubric and he changes his mind, he can add the skill again by re-uploading the file.